# Request ID, method, route and status code attributes

`anthropic.request.id`, `http.request.method`, `http.route` and `http.response.status_code` describe the HTTP exchange on an OpenTelemetry span for a Claude API request.

- `anthropic.request.id` (string): the value of the `request-id` response header.
- `http.request.method` (string): the HTTP method, for example `POST`.
- `http.route` (string): the endpoint's path with placeholders for path parameters, for example `/v1/sessions/{session_id}`.
- `http.response.status_code` (int): the final response's status code, or for a stream the status code sent with the headers. It is absent when there was no response.